**Study assistant that shows its evidence**

*I'm making a tool where students ask questions about their course readings. They should see the passage behind every statement. Which Claude API feature is meant for that?*

Citations. The feature grounds Claude's answers in documents you supply and returns the exact passages that support each claim. That suits any application that answers questions about documents and has to track and verify where a statement came from, or display sources to its users.

Send the readings as PDF, plain text or custom content documents with `citations.enabled=true`. All active models support it. Two limits matter for your design: images cannot be cited, and combining citations with structured outputs (`output_config.format`) returns a 400 error.